Anthropic's Files API, served at `/v1/files`, stores an uploaded file and returns a `file_id` that later Claude requests can cite in place of the file's content. Its data handling is rated on two items, zero data retention (ZDR) and HIPAA, and the status for each is "Not eligible". Data sent to `/v1/files` therefore falls under neither one. The ZDR status comes with a retention detail: files are kept until they are explicitly deleted or reach their configured expiration.